**Q: I edit Shopify themes. Is there a Claude plugin that hooks up a language server for Liquid files, and is it actually from Shopify?**

Yes on both counts. The plugin is called Liquid LSP, it appears in the Claude plugin marketplace, and Shopify is named as its maker. LSP stands for Language Server Protocol, and the plugin's job is to supply that kind of integration for Shopify Liquid templates. The language server behind it is the theme language server from the Shopify CLI, so Liquid LSP connects to Shopify's own tooling for themes. Its marketplace listing describes it in one line: "LSP integration for Shopify Liquid templates via the Shopify CLI theme language server."